A release engineer, Dmitri, wants his build pipeline to drop a note into the team's Zoom channel whenever a deployment finishes. Nobody needs to click anything or reply. He is unsure which of Zoom's two chat integration types to choose.

The `build-zoom-team-chat-app` skill in the Zoom plugin for Claude recommends the Team Chat API for two use cases: sending notifications from scripts or CI/CD, and automating messages as a user. Dmitri's pipeline note is the first case.

In practice he authenticates with User OAuth (the `authorization_code` flow), uses the scopes the skill lists (`chat_message:write` and `chat_channel:read`), and has the pipeline call `POST https://api.zoom.us/v2/chat/users/me/messages`. The note will appear as sent by the authenticated user. If he wanted buttons, forms or slash commands, the skill would point him to the Chatbot API, which is not interchangeable with the Team Chat API.